To turn an existing `ant` command into one that also prints its HTTP exchange with the Claude API, a developer can leave the resource and action as they are and insert one word before them. Take the beta command that lists agents. The word to insert is the global flag `--debug`, placed between the program name and the resource:

```bash
# normal command
ant beta:agents list

# same command, debugged
ant --debug beta:agents list
```